**Passing a version, betas or a workspace ID when retrieving an environment**

A version string, a list of betas and a workspace ID can each travel in a header when a client retrieves an environment from the Claude API. The version string goes in `anthropic-version`, the list goes in `anthropic-beta` as an array of AnthropicBeta values, and the workspace ID string goes in `anthropic-workspace-id`. These are the three headers listed for the beta Get Environment endpoint, `GET /v1/environments/{environment_id}`, and all three are declared optional.